Pasting a full URL where a host name belongs gets a credential refused by the Claude Tag API, a beta for Claude Enterprise organizations only. Strip the scheme and any port, leaving a dotted name like `api.example.com`; IP addresses and dotless names are refused from `allowed_hosts` too. Paths have two mistakes of their own: `v1/data` lacks its leading slash, and `/` on its own isn't accepted in `path_prefixes`. To match every path, leave that list empty instead.